While testing the link between Claude and a retailer's stock lookup tool, an engineer spots a `401` in the logs and prepares to roll back the evening's work.

That status may be harmless. In a Claude Enterprise MCP tunnel, the `mcp-proxy` log writes `request completed` lines. The `request_host` field holds the connector's hostname, which identifies the line to read, and the `status` field holds the MCP server's response.

Timing decides the meaning. A `401` before the member signs in to the connector is normal. A `200` or `202` at the time of the request means that the tunnel works. If there is no line for the call, or the call shows another status, the next task is to find where the request failed.

The engineer should therefore sign in, have Claude call a tool, and read the status on that call's line.